**Q: I'm trying Claude on Google Cloud for the first time, the Google-managed flavor at `aiplatform.googleapis.com`. I've got gcloud installed. How do I prove who I am in a curl request?**

Send a bearer token that comes from your gcloud application-default credentials. Anthropic's example of the Claude Messages API on Google Cloud (Google managed) does this in a single header:

```bash
-H "Authorization: Bearer $(gcloud auth application-default print-access-token)"
```

The shell runs `gcloud auth application-default print-access-token` and places the printed access token after the word `Bearer` in the `Authorization` header. Keep the double quotes so that the `$(...)` substitution runs. The Google Cloud (Anthropic managed) example uses this same header, while the Microsoft Foundry example uses an `api-key` header.